Cowork is a way to use Claude in the Claude desktop app. The user gives Claude access to a desktop folder of their choosing, and Claude can read, edit, and create files directly in it. Finance teams can start several analyses at once while steering Claude's thought process as it creates each deliverable. As of February 5, 2026, Cowork was a desktop-only research preview in beta on all paid Claude plans, starting with Mac, with Windows coming soon.